**I'm new to dynamic workflows in Claude Managed Agents and want my UI to list a run's stages as soon as the run exists. Which event gives me that?**

Listen for `workflow_run.created` on the session's stream. In Claude Managed Agents (beta), it arrives when the agent has dynamic workflows turned on and a workflow run has been created. It carries `workflow_run_id`, the run's `name` and `description`, and `phases`, which holds the phases declared for the run. In C# and Go the fields are `WorkflowRunID`, `Name`, `Description` and `Phases`.

Normally a status event comes next. After an interrupt, though, that status event might not arrive, so your UI should render the run from `workflow_run.created` without blocking on a follow-up.